**`confirmed: true` on the inline comment tool**

`confirmed: true` is a value passed to `mcp__github_inline_comment__create_inline_comment`, the tool that Claude Code Action uses to leave inline comments on pull request code. With it, the comment is posted immediately. Without it, the comment is buffered and handled after the session ends. The automatic PR review example in the action's solutions guide asks for it in the prompt:

```yaml
prompt: |
  REPO: ${{ github.repository }}
  PR NUMBER: ${{ github.event.pull_request.number }}

  Use `mcp__github_inline_comment__create_inline_comment` (with `confirmed: true`) to highlight specific code issues.
```